**Sorting server names into "leave alone" and "test"**

Two questions settle whether a server name needs attention before a move from Claude Opus 5.5 to Claude Opus 5.6. Is it short? Does it use only ASCII letters, digits, hyphens, and underscores? With two yes answers, no change is required. A long name, or one with other characters, might be rejected with a 400 error, so try it and rename the server if that happens. The rule applies to servers used through the MCP connector.